`execution_identity` names the IAM role that an agent's sessions run as in Claude Managed Agents on Amazon Bedrock (beta). Amazon Bedrock requires it when you create an agent. A session can name another role, and it then runs as that role. The Java and PHP SDKs spell the field `executionIdentity`, and the C# and Go SDKs spell it `ExecutionIdentity`.